The scientific-problem-selection skill, part of the bio-research plugin in Anthropic's anthropics/knowledge-work-plugins repository, gives its three entry points (pitch an idea, troubleshoot a problem, ask a strategic question) one shared pattern. Claude is told to ask first for a short version, 1-2 sentences, of the idea, problem or question. It then returns a summary of no more than one paragraph that rephrases the input to show understanding. After that it asks for a bit more detail, and finally it guides the user through the relevant skills, meaning the numbered modules of the framework.